Department heads keep asking Ingrid, an IT director, to bring Claude into their Slack channels. Her company is on a Claude Enterprise plan, and its organization has Zero Data Retention (ZDR) in place. Before promising a date, she checks whether the two can coexist.

They can't. Claude Tag, the feature that lets Claude work in Slack channels, stores channel memory and session transcripts, and ZDR doesn't permit that storage. An organization with ZDR therefore has no access to Claude Tag, even though Enterprise is otherwise an eligible plan along with Team.

Two other configurations also rule it out. One is a customer-managed encryption (CMEK) policy. The other is the HIPAA configuration for Claude Code (local mode) and Cowork (local mode). Any one of the three makes Claude Tag unavailable, so Ingrid should tell the department heads that setup isn't an option for this organization.